Recovering the prompt behind a refused result in a Claude Message Batch depends on the application's own records, because the results leave out the original request. A Python dictionary that maps IDs such as `"question-1"` to prompt text is enough. Each result entry supplies the matching key as `entry.custom_id`, so `prompts[entry.custom_id]` returns the text to resend.

```python
for entry in client.messages.batches.results(batch_id):
    content = prompts[entry.custom_id]
```